**Why does the NCR skill in Claude for Manufacturing automate recurrence searches and customer escape notices? Quality people know to do those already.**

They do know, and the skill's argument starts from that. The `ncr-writeup` skill belongs to Anthropic's Claude for Manufacturing plugin, in the anthropics/claude-plugins-official GitHub repository, and helps write nonconformance reports (NCRs). It includes a reference file, `recurrence-and-escape.md`, covering two steps: checking whether a defect has happened before, and drafting a notification when a nonconforming part has reached a customer. Its reasoning is that everyone agrees both steps should happen, yet they do not happen, because "the moment they need to happen is the moment everybody is busy." The skill therefore makes both steps automatic.